Players of a text adventure can rename their character at any point, and the game then rewrites the old name throughout the stored conversation before the next Messages API call. The game runs on Claude Opus 5.5, and the developer expects an uneventful move to Claude Opus 5.6.

Most of it is. Prices are the same for the two models, and the settings for thinking and tool choice carry over. The ID changes from `claude-opus-5-5` to `claude-opus-5-6`.

Two checks come first. One is the data retention requirement of Claude Opus 5.6, which has to be met. The other is whether the code edits earlier turns, and the rename feature does exactly that. When thinking blocks are sent back to Claude Opus 5.6, earlier turns must stay unchanged, or the request can return a 400 error. The rename logic needs rework before the switch.